A Slack channel that was removed from Claude Tag can come back with a different identifier, because Claude's next use of the channel can set it up again. The reason is that a stored `enabled: false` is one of the channel's settings and is deleted along with the rest, leaving the channel to inherit once more. Keeping Claude out of a channel is therefore not achieved by the Claude API's beta Remove Slack Channel endpoint, DELETE `/v1/organizations/claude_tag/slack_channels/{id}`.